Twelve Azure services at a regional parking operator will eventually call Claude, from a signage writer to an appeals sorter. A developer has started a spreadsheet to track twelve directory entries, one per service, to stand for Anthropic's API.

One is enough. In Workload Identity Federation with Microsoft Entra ID, a single app registration represents the Claude API audience, meaning the resource that tokens are requested for, and every workload in the tenant requests tokens for it. The Azure CLI creates it and returns its `APP_ID`:

```bash
APP_ID=$(az ad app create --display-name claude-api-federation --query appId -o tsv)

az ad app update --id "$APP_ID" \
  --identifier-uris "api://$APP_ID" \
  --set api.requestedAccessTokenVersion=2

az ad sp create --id "$APP_ID"
```

The last command is required. It creates the service principal, and the audience does not resolve in the tenant without one. The developer needs permission to create one app registration and service principal in the Entra tenant.